The exam-forecast skill in the claude-for-legal law-student plugin pays attention to how many past exams it has. With fewer than 3, it flags a thin sample and treats pattern inference as weaker. When only 1-2 past exams are available, the skill tells Claude to say so explicitly. Its stated reason is that "any pattern inferred from 1 exam is noise."